**Q: If I start a conversation with Claude in my browser at my desk and then head out, can I carry on from the iOS app, or do I have to start over?**

You can carry on. The Claude iOS app, which Anthropic launched on May 1, 2024, syncs your chat history with your web chats, so you can pick up where you left off across devices. Anthropic listed this feature as "Seamless syncing with web chats." The company also said the app offers the same intuitive experience as using Claude on mobile web, including the chat history syncing and support for taking and uploading photos.